Which account the person logs in to decides whether a link is made. Say a user signs up with Claude (in beta) while adding your connector, and you prompt for a fresh login, holding Claude's authorization request in the meantime. Entering the account that has their Claude email address earns the link, and your permission screen follows. Entering some other account produces no link. These rules apply when the email address matches an existing account that requires a login first.